Searching the Claude Console for somewhere to paste a callback URL, the developer of a freight-quoting tool wants Anthropic to call the company's server whenever a message is flagged for possible misuse. No such callback exists. Under Enterprise Frontier Safeguards (beta), these reports are called Safety Cases, and Anthropic sends no webhooks for them. It doesn't notify you automatically when it creates one.

Two ways of finding out are available. If a workspace has a Case bucket, the cloud storage where Anthropic writes readable Safety Case files, the developer can monitor it for new files and route an alert to a SIEM or ticketing system. The other way is a scheduled job that polls the Safety Cases API, which serves the same Safety Cases over HTTP. That API is in beta and available on select platforms.